A developer maintaining an iPhone app wants Claude to help rename a method, but first needs to know everywhere the method is called and what type each value has. She would also like mistakes in the code flagged as soon as they appear.

Swift LSP, a plugin in the Claude marketplace, addresses this. It gives Claude real-time Swift code intelligence via SourceKit-LSP. Four capabilities come with it: instant diagnostics, go-to-definition, find references and type info. For her rename, find references locates the uses of the method, go-to-definition leads to where it is declared, type info shows the types involved, and instant diagnostics report errors.

To get it, she opens the Swift LSP listing in the Claude marketplace and selects "Add to Claude".